**Why bother putting a job ID in the placeholder result? My backend already tracks `tool_use_id`.**

The ID is there for Claude's use. A running result is the immediate `tool_result` with `"status": "running"` that makes a custom tool call async on the Claude API, and its `content` should both state that the work is still going and name what identifies it, as in "Started job 12. The tests are still running."

If you have another tool that accepts such an ID, say one that cancels a job, Claude needs the ID to call it. When several async calls run at the same time, repeat the ID in every late result too. On models that support async tools, that can help Claude match each output to the call it came from.